**Q: Can I bundle all my preserved-thinking fixes into one big pull request? It would save review time.**

Keep them separate: one cause per diff. In a Claude API preserved-thinking migration, for models such as Claude Fable 5.1, each cause is a way your harness rewrites earlier content and so produces a prefix break that invalidates later `thinking` blocks.

Separate diffs have two benefits. A fix that has to be reverted comes out cleanly without taking the others along. A measured effect can also be attributed to the fix that produced it. For example, freezing a re-rendered system prompt and stopping the removal of a per-turn reminder belong in two diffs, each measured on its own.